Renata runs marketing for a chain of three bike shops and buys ads on several social networks. Each morning she opens one ad manager after another, and she wonders whether she could handle the work from the chat window where she already drafts her copy with Claude.

A plugin in the Claude marketplace is built for that: "Social Ads by OG: TikTok, LinkedIn, Meta, Snapchat, Pinterest & Reddit Ads". Its listing says it lets a user create, manage and report on TikTok Ads, LinkedIn Ads, Meta Ads (meaning Facebook Ads and Instagram ads), Snapchat Ads, Pinterest Ads and Reddit Ads inside Claude. The work happens on the user's live accounts, so Renata would be acting on the same accounts her shops already advertise from. The listing page has an "Add to Claude" button for installing it.